Stopwatch timing led a sailing-club developer astray. Her race-scoring assistant has Claude run handicap calculations that finish in seconds, and she budgeted for seconds. She also attaches the results file to every message, including questions such as "when is the next regatta?"

Two rules of the Claude API's code execution tool change her estimate. Both apply when the tool is billed by time, which means the request includes neither `web_search_20260209` (or later) nor `web_fetch_20260209` (or later). First, execution time has a minimum of 5 minutes, so a calculation lasting seconds is billed at that minimum. Second, including files in a request triggers billing for execution time even if Claude never calls the tool, because the files are preloaded onto the container. She should budget at least 5 minutes for a short run and attach the results file only to messages that may need it.